**Q: My MCP client has always called `resources/subscribe` to watch a file. Is that still how it's done on 2026-07-28?**

A: No. In Model Context Protocol (MCP) version 2026-07-28, the former `resources/subscribe` RPC is replaced by a field in the `subscriptions/listen` request, which opens a long-lived channel for notifications. The request's `notifications` param is a `SubscriptionFilter`, and its `resourceSubscriptions` field takes an array of resource URI strings:

```json
"notifications": {
  "resourceSubscriptions": ["file:///project/config.json"]
}
```

Listing a URI there subscribes the client to `notifications/resources/updated` for that resource. Don't confuse it with `resourcesListChanged`, a boolean in the same filter that opts in to `notifications/resources/list_changed`, which concerns the list of resources and not updates to a specific one.